`/explore-data`, a skill in the data plugin of anthropics/knowledge-work-plugins, uses two thresholds to flag high null rates as a data quality issue. A column with more than 5% nulls gets a warning, and a column with more than 20% nulls gets an alert. The skill writes the rule as "Columns with >5% nulls (warn), >20% nulls (alert)" in its "Identify Data Quality Issues" step.